The Claude Tag API is the programmatic interface for managing a Claude Tag Bundle's domain entries, the rules that allow or block Claude's network requests to named hosts. It is a beta feature, and its beta header is `experimental-claude-tag-2026-10-21`. Availability is limited by plan: only Claude Enterprise organizations can use the Claude Tag API.